Filtering a search by author, tag, type or last update time is listed as a capability of real Glean, through the facets `author`, `tag`, `type` and `last_updated_at`, along with facets specific to individual datasources. Only one facet is described as working everywhere, on Glean and on Glean-compatible backends alike: `datasource`, the source app. In requests that the enterprise-search skill sends to `/rest/api/v1/search`, the chosen facet goes in the `fieldName` property of a FacetFilter.

```json
{"fieldName": "author", "values": [{"value": "...", "relationType": "EQUALS"}]}
```